Kwame interns on a sportswear marketing team and uses QuickDesign from claude.ai with his own account. The connector is green, yet one tool refuses to run and returns `403 forbidden`. He asks whether installing the command-line program would get around it.

The QuickDesign skill's troubleshooting guide explains this error on an MCP tool, meaning one of the `quickdesign_*` tools that QuickDesign's remote server offers to claude.ai. The likely cause is that the tool requires a paid plan or a specific scope, and the user's account doesn't have that entitlement. The guide adds that this is the "same as in the CLI".

QuickDesign's two paths, the `quickdesign` CLI and the MCP connector, hit the same backend with the same identity and the same credit pool. If the missing entitlement is the cause, Kwame's account lacks it on both paths.